**Q: If a search only brings back two hits instead of ten, surely Anthropic charges me less for it?**

The fee stays the same. With the web search tool on the Claude API, one search is one use however many results it returns, so two hits and ten hits are both charged at the rate of $10 USD per 1,000 searches.

Where the results do matter is the token side of the bill. Search results are counted as input tokens, and not just once. They count while Claude goes on searching within the same turn, and they count again in later turns of the conversation. The amount of result content therefore affects your input token charges even though it has no effect on the per-search fee.